Comparing several studies side by side in Claude can be done by extending a set of paper search results with extra columns that AI generates. A user might add a column for population and sample, one for methods used, and others for findings, results, limitations or datasets; research gaps and future research are also among the options. The outcome is an evidence table, and the Claude marketplace plugin that produces it is SciSpace.